To decide whose signatures matter, a 3D printing service's checker counts the keys that the server hands over: two keys served means two signatures needed, and one key served means one.

With that logic the server sets its own bar. For the Access Transparency transparency log (beta, Compliance API), the served verifier key set is untrusted, and Anthropic's Published key fingerprints table is the reference. The developer computes each fingerprint locally:

```python
import base64, hashlib
fingerprint = hashlib.sha256(base64.b64decode(public_key))
```

A key is kept only when its algorithm is supported and that SHA-256 of the decoded `public_key` appears in the table. Each key's dates come from the table as well. The table also defines the required signers, whatever the key set contains. If a required key is missing from the key set, the verifier rejects the newly fetched checkpoint, the log's signed statement.